**ZDR and HIPAA status of Managed Agents**

*Is Claude Managed Agents eligible for zero data retention? What about HIPAA? And do session transcripts go away on their own?*

Managed Agents (beta) is not eligible for zero data retention (ZDR), with one exception: self-hosted Managed Agents under Legacy ZDR. Sessions are stateful resources, and their transcripts persist until you delete them.

For HIPAA, Managed Agents is not eligible, and that status extends to all of its sub-features, the session viewer included.

The endpoints that these data handling terms apply to are:

- `/v1/agents`
- `/v1/sessions`
- `/v1/environments`